**How to get a 1M token context window in Claude Code**

These steps apply to Claude Code on a paid Claude plan (Pro, Max, Ultra, Team or Enterprise). The context window is the number of tokens that the model can take in during a conversation.

1. **Check which model you are using.** Ten models have a 1M token window in Claude Code with no condition attached: Claude Fable 5.2, Claude Fable 5.1, Claude Fable 5, Claude Opus 5.5, Claude Opus 5, Claude Opus 4.8, Claude Opus 4.7, Claude Sonnet 5.5, Claude Sonnet 5 and Claude Haiku 5.5.

2. **For Claude Opus 4.6 or Claude Sonnet 4.6, select the 1M variant.** Both models reach 1M tokens through an identifier that ends in `[1m]`. Use the `/model` command:

```
/model
```

Select the identifier for the model you want:

```
claude-opus-4-6[1m]
claude-sonnet-4-6[1m]
```

3. **Check whether usage credits must be enabled.** The rule is different for each of the two models. With `claude-opus-4-6[1m]`, users on the Pro plan must enable usage credits to get access. With `claude-sonnet-4-6[1m]`, usage credits must be enabled on paid plans in general, and the exception is usage-based Enterprise plans.

A Pro subscriber therefore needs usage credits for either variant. Someone on Max who picks `claude-sonnet-4-6[1m]` needs them too, whereas a user on a usage-based Enterprise plan can select that identifier without enabling them.